**Questions newcomers ask about repositories in self-hosted Claude Managed Agents**

**Can anyone turn on the self-hosted option?**
Access is by request, and the request goes to your Anthropic account team. If your Claude Console organization has been granted access already, sign in to the Claude Console and switch to that organization.

**What is a repository attachment good for?**
It serves two kinds of work. In one, the agent reviews your code or answers questions about it. In the other, the agent makes changes and leaves them on a branch for your team to review.

**I only have a few loose files. Do they need a repository?**
No. Files that aren't in a repository are handled by moving data in and out of the session.

**How does a repository get into a session?**
Add a `github_repository` resource when you create the session. It carries the HTTPS URL of the repository and an access token. The host must be one that your server allows.

**Our code isn't on GitHub. Is there another resource type?**
Despite its name, `github_repository` is the type to use for any Git host.

**Do the usual Managed Agents GitHub requests change on a self-hosted server?**
The requests for accessing GitHub in Claude Managed Agents work on your own server as well. That includes token rotation, the request that swaps in a new access token.

**Is there anything to check before attaching?**
Look at who has commit rights. A repository can hold skills in its `.claude/skills` directory, and through them any committer can give the agent instructions.